**Q: What does the Claude for Manufacturing `daily-production-report` skill check before it gets to any production numbers?**

Before step 1 of its workflow, on every run, it does a lockout check to find the machines to lock out. The skill tells Claude to run this, unless `morning-plant-pulse` already ran the script in Chain 3, the chain that runs the report overnight:

```
python3 -I <this skill's folder>/../morning-plant-pulse/scripts/pulse_compute.py \
  --exports <export folder> --safety-only [--profile <profile_path>] [--diagnoses <folder of diagnosis records>]
```

Two conditions apply. `--profile` is left out when the report is for a site other than the profile's default. Outside Chain 3, the script is never run with `--out`, because the report's figures come from the later workflow steps.